An integration test for a gardening-advice chatbot fails: it changed two caps on a Claude workspace and expected two items back, but only one arrived.

The test's expectation is wrong. After a workspace update in the Claude Rate Limits API, the response's `limits` lists the overrides (workspace-specific values) still stored on that group. A limiter type that was cleared drops out. Setting `requests_per_minute` to 2000 and clearing `input_tokens_per_minute` on the Claude Opus 5.5 group leaves this, when the group has no other override:

```json
{
  "limits": [
    {
      "type": "requests_per_minute",
      "value": 2000,
      "org_limit": 4000,
      "source": { "type": "workspace" }
    }
  ]
}
```

The test should assert that the cleared type is absent. It should also accept an empty `limits`, which is what comes back once no override remains. The update takes Admin API credentials and isn't available on Claude Platform on AWS.